A developer building a contract-review tool hands a Claude Managed Agents (beta) multiagent session hundreds of documents and wants a Python client that follows the job from beginning to end. The agent has dynamic workflows, which let it start runs for work with many pieces, and each run reports its progress as session events. The order of the first two calls is fixed in a loop that follows runs: open the event stream, then send the task while the stream is open.

```python
with client.beta.sessions.events.stream(session.id) as stream:
    client.beta.sessions.events.send(
        session.id,
        events=[{"type": "user.message", "content": [{"type": "text", "text": task}]}],
    )
    for event in stream:
        print(event.type)
```

Here `session` is the session already created, and `task` is the text of the request. The stream is therefore in place before the agent begins work that can produce `workflow_run.created`.